**I keep doing the same chores in Claude every week. Is there a plugin that can turn them into something that runs on its own?**

Yes, the Make plugin is meant for that. It is listed in the Claude marketplace at claude.com/marketplace/plugins/make, and its listing says it takes recurring work that you notice while using Claude and turns it into Make automations and AI Agents. Those automations and agents keep running in the cloud after you create them. The starting point is a repeated task that you spot yourself in Claude, and the result is either an automation or an AI Agent built in Make.